**A gold recommendation slips past a names-only Claude filter**

"It is a great time to invest in gold!" was allowed when Claude saw nothing more than category names, in Anthropic's `moderate_message` Python example running `claude-haiku-4-5-20251001`. The outcome changed once the prompt described one category as content containing financial, medical or legal advice and added that financial advice includes guidance on investments, stocks, bonds or any financial planning. With that wording in place, the same model reported a violation. The category that gained this definition is `Specialized Advice`, and the function that supplies it is `moderate_message_with_definitions`.